`https://token.actions.githubusercontent.com` is the `issuer_url` to supply when registering GitHub Actions as a Workload Identity Federation issuer through the Claude Admin API. An issuer registers an OIDC identity provider with the organization. Pair the URL with `jwks={"type": "discovery"}` and a name. This Python SDK call requires an `org:admin` OAuth access token:

```python
import anthropic

client = anthropic.Anthropic()
issuer = client.organization.federation.issuers.create(
    name="github-actions",
    issuer_url="https://token.actions.githubusercontent.com",
    jwks={"type": "discovery"},
)
print(f"id: {issuer.id}")
```